A jobs board for construction workers in the Gulf serves applicants who write in Arabic, Hindi and Bengali. The developer has prototyped a résumé helper in English on Claude Haiku 5.5 and asks which of the three languages deserves the most testing.

Anthropic's zero-shot Global-MMLU scores offer a starting point. Global-MMLU extends the MMLU test set to 42 languages, and each score is relative to the same model's English result:

| Language | Claude Fable 5.2 | Claude Opus 5.6 | Claude Sonnet 5.6 | Claude Haiku 5.5 |
| --- | --- | --- | --- | --- |
| Arabic | 99.6% | 99.2% | 98.7% | 96.6% |
| Hindi | 99.4% | 99.2% | 98.8% | 96.6% |
| Bengali | 99.2% | 98.8% | 98.0% | 95.4% |

On Claude Haiku 5.5, Bengali sits 1.2 points under the other two, slightly beyond the roughly 1-point noise range, so it gets extra tests. All runs used adaptive thinking at `max` effort, and the figures don't rank the models.